Kenji, a mobile app developer, wants several pieces of work moving in parallel. He can't decide whether to launch each one himself on his laptop or describe everything in one conversation and let Claude start and follow the pieces elsewhere.

The two approaches map to two features. Claude Code's agent view, opened with `claude agents` and currently in research preview, runs sessions on his own machine, and he dispatches each one by typing a prompt and pressing `Enter`. Projects is the feature for having Claude start and track parallel sessions in the cloud from one conversation.

So Kenji has two questions to answer: where the sessions run, and who launches them. Local sessions that he starts one by one call for agent view. Cloud sessions that Claude starts and tracks call for Projects.